**A coworker told me that hooking IFTTT up to Claude only gives it read access, so it can look at data but can't actually do anything. Is that right?**

No, querying data is only one of three abilities described. The IFTTT listing in the Claude marketplace says that connecting IFTTT to Claude lets Claude run actions, query data, and manage your automations. It puts the reach of this at 1,000+ services. The tool names follow the same split: alongside `run_query` for queries there is `run_action` for actions, and tools such as `create_applet` and `enable_applet` deal with Applets, the automations in IFTTT.